**What's the risk if a Slack admin uninstalls the Claude app while Claude Tag read-only mode is on? Does the mode stop them?**

It doesn't. Uninstalling Claude's Slack app is an allowed action under read-only mode, and the consequences can be serious: it can disconnect the workspace and delete the workspace's data.

The mode does refuse disconnecting a Slack workspace or Enterprise Grid in claude.ai, even when an organization owner tries. So the claude.ai route is closed while the Slack uninstall route stays open, and read-only mode alone won't guarantee that a workspace stays connected. The Claude Tag API that the mode accompanies is in beta and available only to Claude Enterprise organizations.